**One Claude configuration came out slower than another in my preliminary latency run, though it's cheaper. Eliminate it?**

Not for that reason. After the quick first pass on a subset of eval tasks, drop only clear losers. A configuration (a model, effort and thinking combination) is one if it falls under your quality bar by more than the margin you set beforehand, or if it is slower than another by more than the noise while offering no better quality and no lower cost. Noise is the gap between two side-by-side runs of your current setup. Yours is cheaper, so slowness alone doesn't remove it.

Cost is checked separately: a configuration that measures above your cost limit per task by more than the noise is marked "above your cost limit" and gets no full pass.